**How can I tell if our Claude Enterprise spending caps are cutting people off?**

The Usage page in Organization settings has two views for this. "Blocked by a spend limit" shows who is blocked right now, who is near their limit, and the member-days lost this month. Time at limit is reported for all members and separately for your top 10% by spend. A spend limit is the control that sets how much can be spent and by whom. Reading both views shows where your limits are working as intended and where your most engaged members may need more headroom.